Before marking a custom tool as strict for Claude Opus 5.6, read through its schema. Confirm that it stays within the JSON Schema limitations, which among other things require `additionalProperties: false` on each object, and take out any nonstandard keywords. Plan as well for output that doesn't match the schema. The definition under review is `input_schema` (Java and PHP: `inputSchema`; C# and Go: `InputSchema`), and only custom tools whose schema fits should receive `strict: true`, the switch for strict tool use.